**Which design system Claude uses, and what users control**

When someone asks Claude for a slide deck or a design in Claude Desktop on third-party (3P), the brand comes from the design system they request, or else from the default. Picking a personal default is up to each user, even where an admin has published design systems for everyone. Updating or removing those published ones is outside a user's reach. They are recognizable on the Design systems page in Settings by the mark **Organization** or **Org default**.